**Upgrading self-hosted Claude Managed Agents with Helm, I keep seeing `the database ended a migration's wait for {lock}`. Is the database killing my migration for no reason?**

There's a reason: another transaction is blocking the migration. A repeating `a migration still waits for {lock}` means the same. Let that transaction finish if you can, since ending it throws away its uncommitted work.

If you must end it, take the `pid` from the log line:

```sql
SELECT pg_terminate_backend(<pid>);
```

When the line has no `pid`, find the waiting migration's row in `pg_stat_activity` and get the blocker from `pg_blocking_pids(pid)` on that row. Once the migration's Job finishes or fails, run `helm upgrade` again.